Rafael is comparing how earlier Fable versions handled his compiler project. Typing the short name `fable` in Claude Code gives him Fable 5.2 on the Anthropic API, and he needs the two versions before it.

Fable 5.1 and Fable 5 are selected by model ID. On the Anthropic API, he runs one of these in a session:

```text
/model claude-fable-5-1
/model claude-fable-5
```

He can also choose Fable 5.1 at launch:

```bash
claude --model claude-fable-5-1
```

His collaborator works on another provider, so she uses that provider's model ID, or pins the version with the `ANTHROPIC_DEFAULT_FABLE_MODEL` environment variable.

Fable 5.1 requires Claude Code v2.1.257 or later, and a request from an older version can fail. Running `claude update` upgrades the installation.